# Worked example: reading the sample NCR in claude-for-manufacturing

The claude-for-manufacturing plugin, in the GitHub repository anthropics/claude-plugins-official, defines a handoff contract for the nonconformance report (NCR), the formal record that something did not meet its requirement. The skill `ncr-writeup` emits the NCR and `root-cause-capa` consumes it. The contract includes an abbreviated YAML sample at `contract_version: 4` with one measurement, containment across all five locations and a recurrence. Its site, people, customer and part numbers are made-up sample data.

**The requirement.** Five fields lead a reader to the exact spot in a customer drawing where the violated requirement is stated:

```yaml
requirement_cited:
  source: "customer drawing"
  document: "4471-B-drawing.pdf"
  locator: "p2, datum B, 4x mounting holes"
  characteristic: "true position"
  stated_value: "0.002 in max"
requirement_not_locatable: false
```

**The scope.** Three parts were found, yet the suspect quantity covers the whole lot:

```yaml
qty_found: 3
qty_suspect: 480
scope_basis: lot
```

The invented `scope_reasoning` explains why. Every part was machined from one lot on one setup with no intervening tool change, and the three came from a first-article recheck, not a full inspection. The whole lot therefore stays suspect until sampled.

**The unknown location.** Containment records where the parts physically are, and one entry admits that nobody knows:

```yaml
- { location: installed_at_customer, qty: 0, uom: each, checked: false, action: "Ask Example Aerospace whether any of the 120 have been installed.", urgency: immediate, owner: null, customer: "Example Aerospace", source_ref: "not verifiable from our records" }
```

Here `qty: 0` is paired with `checked: false`. Since nobody has confirmed whether parts are installed, the entry states that uncertainty instead of being left out of the list.